**Q: How do I make Claude Code's "allowRead is ignored" sandbox warning go away? The entries sit in our repo's `.claude/settings.json`, which the whole team uses.**

Removing the entries from the file named in the warning is what clears it. That holds for both variants: `allowRead` entries ignored under `allowManagedReadPathsOnly`, and `allowedDomains` entries ignored under `allowManagedDomainsOnly`, each a lock that managed settings set.

Think twice in your case, because the file is shared. Some teammates may not be under the managed lock, and you can keep the entries in the project's `.claude/settings.json` for them. The cost is that `/status` and `claude doctor` go on showing you the warning, which is acceptable since it doesn't require any action from you.